Grading thousands of essays against one long rubric is work that can run asynchronously and repeats the same prompt text in every request. On Claude Platform such a job can collect two savings together. Prompt caching lets later requests read the rubric at a model-dependent fraction of base input price, and its multipliers stack with a 50 percent reduction on input and output tokens for high-volume asynchronous processing. The service that provides that reduction is the Batch API.